**Which of my requests actually count as "using async tools" for data handling purposes?**

Look at the endpoint and the request's contents. The terms cover `/v1/messages` requests on the Messages API that use the wait tool or that contain tool results with `status: "running"`. Either one is enough. The wait tool is the tool your application declares and answers so that Claude can pause for a pending result. A running result is a `tool_result` block that leaves a slow call open.

For such requests, async tools are eligible for zero data retention (ZDR), with restrictions for Covered Models. A message thread isn't ZDR eligible, and its retention applies to the whole conversation. Async tools are not eligible for HIPAA.